`kms:GenerateDataKey` is the action that the template's key policy lets Amazon S3 call, for your account and your bucket, so that S3 Inventory can deliver its daily reports. The policy also lets your account administer the key. When you create the KMS key for Enterprise Frontier Safeguards (beta) customer-owned storage with your own tooling, copy this policy from the CloudFormation template that the Claude Console provides. The key itself must be single-region and symmetric, have rotation on, and sit in the bucket's AWS account and region.